**One letter that changes the address**

Dmitri is writing a script to print every sales group in his company's Zoom account. His notes show three similar addresses, one older and two that differ only by a final "s", and he can't tell which to use.

In the Zoom Revenue Accelerator API, the plural path lists account teams:

```
GET /zra/teams   ListTeams
GET /iq/teams    ListAccountTeamsDeprecated
```

The first line is the current operation. The second is its older form and is the only deprecated operation among the 18 in the Teams tag, the group of team endpoints. Every other team operation uses the singular `/zra/team`, as in `POST /zra/team` or `GET /zra/team/{teamId}`. All paths sit on `https://api.zoom.us/v2`, according to the Revenue Accelerator reference in the Zoom plugin of `anthropics/knowledge-work-plugins`.